Halfway through moving her claude.ai chats into Claude Desktop on third-party (3P), a grant writer named Oluwaseun stops at a browser card. It reads "Claude Desktop Import would like to connect to your Claude chat account," and she wonders how much access the **Authorize** button hands over.

That card belongs to the sign-in route in step 1 of the **Import from Claude** wizard, which starts with **Sign in to claude.ai…**. Clicking **Authorize** grants exactly one permission: a one-time export of her own data. Other workspace members' content isn't part of that export. After she authorizes, she goes back to Claude Desktop and clicks **Fetch export** to retrieve the history. The import is a one-time copy, so anything she does on claude.ai afterward won't show up in Claude Desktop unless she imports again.